Two hundred thousand generated tokens cost as much as a full million tokens of base input on any Claude model in Anthropic's price list. On Claude Sonnet 5.6, either amount comes to $2. On Claude Opus 5.6 it is $4, on Claude Fable 5.2 it is $8, and on Claude Haiku 4.5 it is $1. The reason is the output token rate, which is five times base input: $10, $20, $40 and $5 per million tokens on those four models, in that order.